The Box plugin is an entry in the Claude plugin marketplace on claude.com. Its listing sums up the plugin's purpose in one line: "Find, analyze and create with Box content in Claude". Three activities are named there, which are locating Box content, analyzing it and creating with it, and all three take place inside Claude.